# Worked Example: Answering an LP's Question with the AngelList Plugin

Suppose an LP, meaning a limited partner in a fund, asks the fund manager about the status of a capital call and about past distributions. AngelList's Claude marketplace listing counts capital call status among the lookups that should be instant yet take up too much of a manager's time, along with LP holdings, valuations and documents. This example follows the request through the AngelList plugin for Claude, which is built on AngelList MCP.

1. **Authenticate.** The manager does this once. That authentication covers queries on capital accounts, distributions and documents across every vehicle of the fund.

2. **Ask by prompt.** The manager types the question, for instance, "What is the status of this capital call, and what distributions has this LP received?" The plugin's tools on these subjects come in get and list forms: `get_capital_call` and `list_capital_calls`, `get_distribution` and `list_distributions`, and `get_capital_account` and `list_capital_accounts`. Financial statements have the same pairing in `get_financial_statement` and `list_financial_statements`.

3. **Verify.** According to the listing, every answer comes with a path back to its source. Before replying, the manager can ask for the underlying document and check the answer against it.

4. **Reply to the LP.** AngelList's stated result is that LP questions get answered on the spot, and that workflows which used to take an email chain are handled in a single prompt.